**Q: I keep a notes file of API quirks for my Claude Code sessions. That's basically what worked for the Twilio Feature Factory, isn't it?**

It's what Michael Carpenter tried first, and it didn't last. The Twilio Director of Product told Anthropic that he began with a simple learnings file where he wrote down API quirks and debugging insights, and that it failed within four sessions.

His next step for the Feature Factory, the self-learning development system he built with Claude Code, was what he called a "documentation flywheel." Hooks write suggestions to a file that Claude can read, and those suggestions auto-clear when the docs are actually updated. Carpenter offered his reasoning as a theory: "the system capturing knowledge has to be lower-friction than the discipline it replaces."